**Test plan: smoke checks for a Java wrapper around the Claude API**

The wrapper calls Claude Opus 5.6 (`claude-opus-5-6`) through the non-beta `client.messages()` path of the Claude Java SDK. Four checks cover the values that it must read correctly.

**Check 1: input size.** Build a `MessageCountTokensParams` with the model and a message, pass it to `countTokens`, and store the result as a `long`.

```java
long tokens = client.messages().countTokens(
    MessageCountTokensParams.builder()
        .model("claude-opus-5-6")
        .addUserMessage("List three uses for a paper clip")
        .build()
).inputTokens();
```

Pass condition: the wrapper reports the number of input tokens.

**Check 2: cache hits.** Send a request that uses prompt caching, then send it again. Record `response.usage().cacheCreationInputTokens()` and `response.usage().cacheReadInputTokens()` each time. Pass condition: both values reach the report, since these two methods are how cache hits are verified.

**Check 3: refusal details.** Give the handler a response whose `stopReason()` equals `Optional.of(StopReason.REFUSAL)`, the condition under which `stopDetails()` is included. Pass condition: the handler unwraps `stopDetails()` with `.ifPresent(...)`, and then unwraps `category()` and `explanation()` separately in the same way.

**Check 4: error classification.** Make the call fail with an API error.

```java
try {
    client.messages().create(params);
} catch (AnthropicServiceException e) {
    e.errorType().ifPresent(type -> System.out.println("Error type: " + type));
}
```

Pass condition: the handler treats the result as `Optional<ErrorType>` and prints values such as `RATE_LIMIT_ERROR` or `OVERLOADED_ERROR`.

Checks 3 and 4 exercise separate code paths. A refusal is read from a returned response, and an API error is read from a caught exception.